A data analyst clones a sample server for chatting with hosted agents and looks for a folder of agent definitions. There is none, and she wonders whether the clone failed and what she still has to create before starting.

Nothing is missing. The Managed Agents MCP server (TypeScript) quickstart in anthropics/claude-quickstarts creates no agents, so it has no `agents/` directory. It works with the agents already in the workspace.

It does need one Managed Agents environment. That environment is created once from `environment.yaml`, and the command for creating it appears both in that file and in `README.md`. She copies the command from either place and runs it a single time. After that she can start the server with `bun run stdio` for Claude Desktop or Claude Code, or `bun run http` for claude.ai.